**If the MCP server rejects a tool call, can my TypeScript client just skip that one and send Claude the results that worked?**

No. Every `tool_use` block from Claude needs a matching result, including the rejected one. When `callTool` throws a `ProtocolError` (the server rejected the call, or the result didn't match the output schema), the TypeScript client in the "Build an MCP client" tutorial adds a failed `tool_result` for that call and moves on:

```typescript
} catch (error) {
  if (!(error instanceof ProtocolError)) throw error;
  toolResults.push({
    type: "tool_result",
    tool_use_id: toolUse.id,
    content: `Tool call ${toolUse.name} failed: ${error.message}`,
    is_error: true,
  });
  continue;
}
```

The first line of the handler rethrows anything that isn't a `ProtocolError`. For the rest, Claude receives the error message and can fix its call.